**Porting from browser use to computer use: relearn caching?**

*Our QA bot runs on the Claude API's browser use toolset, and we're building a sibling that drives a full desktop through computer use. How much of our prompt caching knowledge carries over?*

All of it, because the two toolsets share the same pair of considerations. First, the presence or absence of screenshots affects the messages cache, the last level in the `tools` → `system` → `messages` hierarchy. Second, the `cache_control: {"type": "ephemeral"}` marker belongs on the toolset's own entry in `tools`, where the breakpoint takes effect after the toolset's definition.

One shared restriction comes with that placement. Neither toolset accepts `cache_control` inside a member's `configs` entry, since the members of a toolset load as a single definition.